A backend developer, Sunita, doubts that rewording a prompt is worth an afternoon. Her team's nutrition app gets mediocre meal plans from Claude through the Claude API, and she wants a number before she puts time into it.

The Claude Academy course Building with the Claude API supplies one. In testing a meal planning prompt, adding output guidelines, meaning a list of qualities and elements the response should have, raised the evaluation score from 3.92 to 7.86. The score more than doubled simply because the prompt told Claude exactly which elements to include, such as the daily calorie amount, meal timing and portion sizes in grams.

That figure comes from the test of that one prompt. For Sunita, the practical step is the same technique: list the elements each meal plan must contain and add them to her prompt as numbered guidelines.